# How to switch Claude Code self-hosted runners to direct registration, and back

By default, a runner with the self-hosted Agent Proxy's address registers through that proxy. These steps make it register with Anthropic directly.

**Step 1: reopen direct access.** Before anything else, reopen the runners' direct access to the Anthropic API. While it is open, sessions can also reach the API without the proxy.

**Step 2: choose the setting that fits.**

*Runners you start yourself.* Pass the `--no-agent-proxy-session-tokens` flag, or set the environment variable:

```bash
export SELF_HOSTED_RUNNER_NO_AGENT_PROXY_SESSION_TOKENS=1
```

*Runners started with an orchestrator.* Two settings are involved. Put `--no-agent-proxy-session-tokens` on the orchestrator, and have your `spawn-runner` hook set `SELF_HOSTED_RUNNER_NO_AGENT_PROXY_SESSION_TOKENS` to `1` on each runner it starts.

*Runners that can't reach the proxy or don't trust its listener certificate.* Use a different variable on the runner, in place of the flag or variable above:

```bash
export SELF_HOSTED_RUNNER_SKIP_AGENT_PROXY_CHECK=1
```

The runner then registers directly, and both it and its sessions hold tokens that also work without the proxy. If `SELF_HOSTED_RUNNER_SKIP_AGENT_PROXY_CHECK` is missing in this situation, each session fails the runner's proxy check.

**Switching back.** Remove whichever flag or variable you set, then replace the runner. Removing the setting does not change a runner that is already running: until it exits, it keeps its tokens that also work without the proxy.